Handed a teammate's Zoom streaming server to deploy, Marisol has to know which packages to install, which secrets to set and which port to expose.

The server is the manual RTMS WebSocket example from the Zoom plugin for Claude, in the `anthropics/knowledge-work-plugins` repository. It implements Zoom's RTMS streaming protocol without the SDK, in JavaScript, using three modules: `ws`, `crypto` and `express`. Its credentials come from three environment variables, and it listens on `PORT`, falling back to 3000 when that variable is unset.

```javascript
const WebSocket = require('ws');
const crypto = require('crypto');
const express = require('express');

const CLIENT_ID = process.env.ZOOM_CLIENT_ID;
const CLIENT_SECRET = process.env.ZOOM_CLIENT_SECRET;
const SECRET_TOKEN = process.env.ZOOM_SECRET_TOKEN;

const PORT = process.env.PORT || 3000;
```

Marisol sets `ZOOM_CLIENT_ID`, `ZOOM_CLIENT_SECRET` and `ZOOM_SECRET_TOKEN` in the hosting environment and opens port 3000, or sets `PORT` to choose another.